The Quality Register, one of the two live dashboards in the Claude for Manufacturing plugin, comes with a standing instruction. Every run that reports the register's URL follows it with this sentence pair: *"Internal: it lists customer names and notification deadlines. Check who you share it with."* The register carries the NCR (the nonconformance record) and the 8D by reference only, and it never holds the content of a redacted customer pack.